**I signed a teammate out "everywhere" using the API, yet their Claude Code routines are still going. I assumed the call shut off everything. Did it fail?**

That is expected behavior rather than a failure. The Claude API's Sign Out User endpoint (`POST /v1/organizations/users/{user_id}/sign_out`, in beta for Claude Enterprise organizations) does not end three things:

- API keys
- OAuth tokens that were not issued for your organization
- the member's Claude Code cloud sessions and routines

The call does end the member's sign-in sessions and the OAuth tokens issued to them for your organization, and it removes their trusted devices. A token can take up to an hour to stop working, though it almost always stops at once.